Before a game studio moves its player-chat triage service from Claude Haiku 4.5 to Claude Haiku 5.5, the producer asks for a spending forecast. The engineer's draft reuses last quarter's token totals and keeps the tight output limit that was tuned for the old model.

Both need another pass. Claude Haiku 5.5 uses a newer tokenizer, so the same chat text counts as approximately 30 percent more tokens than on Claude Haiku 4.5. The precise increase depends on the content, which makes a flat multiplier only a rough guide.

Three steps apply:

1. Recount the prompts' tokens for Claude Haiku 5.5.
2. Revisit `max_tokens`, the output limit of a request. Existing values stay valid, but thinking tokens count toward the limit, so a small one can stop after a `thinking` block and before any text.
3. Redo the cost estimate from the new counts.